One run of `terraform apply` makes two connections, and that matters where the Claude API accepts an identity token a single time, as it does by default for GitHub Actions. The second connection needs an access token saved from the first. With the beta `anthropics/anthropic` Terraform provider, a Workload Identity Federation profile chosen through `ANTHROPIC_PROFILE` keeps that token. A pipeline configured instead with the federation environment variables, such as `ANTHROPIC_FEDERATION_RULE_ID`, has no saved token and fails in that setting.